**Design note: separating shared context from per-request content in a Message Batch**

*Context.* A service answers a list of questions about one long text, using Claude Opus 5.6 (`claude-opus-5-6`) through the Message Batches API and the Anthropic Python SDK. The API runs requests asynchronously and supports prompt caching, so content repeated across requests can be marked for the cache.

*Decision.* The document goes into the system prompt and the question goes into the user message. The document's text block is marked with `"cache_control": {"type": "ephemeral"}`, and every request receives the identical `system` value. Anthropic's cached-batch example has this layout:

```python
from anthropic.types.message_create_params import MessageCreateParamsNonStreaming
from anthropic.types.messages.batch_create_params import Request

shared_system = [
    {"type": "text", "text": "You are a literary analyst."},
    {
        "type": "text",
        "text": large_document_text,
        "cache_control": {"type": "ephemeral"}
    }
]

message_batch = client.messages.batches.create(
    requests=[
        Request(
            custom_id=f"analysis-{i}",
            params=MessageCreateParamsNonStreaming(
                model="claude-opus-5-6",
                max_tokens=16000,
                system=shared_system,
                messages=[{"role": "user", "content": question}]
            )
        )
        for i, question in enumerate(questions)
    ]
)
```

*What stays fixed.* `shared_system` is built once, as a list of two text blocks. The brief role instruction comes first and has no cache marker. The large document comes second and is the only block with `cache_control`. The model and `max_tokens=16000` are also the same throughout.

*What varies.* `enumerate(questions)` supplies an index and a question for each `Request`. The index forms the `custom_id`, and the question is the only user message.

*Implementation detail.* The two helper types live in separate modules: `Request` in `anthropic.types.messages.batch_create_params`, and `MessageCreateParamsNonStreaming` in `anthropic.types.message_create_params`. A `Request` is given a `custom_id` and `params`, and `system` is set inside `params`.